Noor, an analyst at a transit agency, asks Claude Code to look up figures on an archive site that is known for responding slowly. After a long wait, Claude says the download ran out of time. She tries again and gets the same result after the same delay.

The wait has a fixed default length. WebFetch, the Claude Code tool that looks something up on a web page, fails a download after five minutes. Retrying doesn't help when the server needs longer than that, and a permission rule for the domain addresses a different problem.

The variable `CLAUDE_CODE_WEBFETCH_DEADLINE_MS` changes the limit. Noor sets it to allow more time for the archive and then asks Claude to fetch the page again. Without that variable, the five-minute limit applies to a WebFetch download.